Nobody at a meal-kit company is sure whether their ordering assistant, on Claude Opus 5.5, alters old messages when it converts them to the app's own types and back. They want to find out from real traffic without affecting customers.

Preserved thinking is the Claude API check that each `thinking` block matches the history that produced it. Where it is not enforced by default, sending the check's header alone, with the `drop_block`/`error` field unset, returns `thinking_mismatch_allowed` entries. Logging them in production locates the edits and leaves what the model receives unchanged. This record-only pass is worth running before replaying conversations with `drop_block`, and its entries are a lower bound on what `drop_block` would remove.

It does not work where enforcement is the default (the 5.6 models, Claude Fable 5.2, Claude Mythos 5.2 and, on the Claude API, Vertex and Foundry, Claude Mythos 5.1), because the header alone gets the 400.